To get the user's agreement on content and look before slide work begins, Claude shows two things in chat. One is an outline giving each item 4-5 bullets filled with real figures rather than placeholders. The other is a list of style choices covering fonts, hex color codes and the chart type planned for each data set. A question about whether both match the user's vision follows. This pre-build step is specified by fsi-strip-profile, the company profile skill in Anthropic's anthropics/financial-services repository.